`managed-settings.json`, the Claude Code managed settings file, can be put into a Linux dev container by the container's Dockerfile:

```dockerfile
RUN mkdir -p /etc/claude-code
COPY managed-settings.json /etc/claude-code/managed-settings.json
```

This approach has a weakness. The Dockerfile is part of the repository, so anybody with write access is able to edit or delete the step. Server-managed settings are the alternative for delivering the policy while keeping it out of the repository.